A blog post tells Kenji that the Claude API turns away a certain kind of request, and a user's bug report says the same. He is about to write an error message in Anthropic's Rust SDK that states this as fact.

The `CLAUDE.md` of anthropic-sdk-rust asks for one step first. A claim such as "the API rejects X" has to be checked against the official API docs before it is written in a comment, an error message or a PR. Neither of the things Kenji read qualifies, since the file says, "A third-party page or a bug report isn't a source."

Kenji opens the official API docs and looks for the behavior there. He writes the error message, and the matching sentence in his pull request, only after checking the claim against what the docs say.